**Tool setups to inspect when Claude Opus 5.6 returns 400**

Two tool configurations pass on Claude Opus 5.5 yet fail on Claude Opus 5.6. In the first, a server attached through the MCP connector has a name the API rejects and must be renamed; a colon does it, as in `localhost:8080`. In the second, an agent on Amazon Bedrock performs computer use with the `computer_20251124` tool. That agent needs a revised agent loop and a move to the toolset named `computer_toolset_20260801`.